**Claude Desktop says `no matching key exchange` when it connects to our old Linux box over SSH. I have sudo on it. What do I change?**

Add a key exchange method that Claude Desktop accepts. Work on the SSH server, or on the jump host if the error text says `jump host`. Keep one SSH login open until a second login works, so you don't lock yourself out.

1. If you sign in with a DSA key, add an ECDSA key first.
2. Update OpenSSH.
3. Check `sshd_config` and the files in `/etc/ssh/sshd_config.d/`.
4. Add `ecdh-sha2-nistp521` to each `KexAlgorithms` line whose list doesn't start with a hyphen.
5. If you edited a line, run `sudo sshd -t` to test the configuration, then reload `sshd`.

Afterward, quit and reopen Claude Desktop.